Each session that Noor's analytics team starts leaves the queue, gets taken by a machine and fails at once. She has restarted the machines twice without knowing what the error is.

The team uses a Claude Code self-hosted environment, where cloud sessions run on runners inside the company's network, in public beta on Team and Enterprise plans. When sessions fail immediately after pickup, the first step is to open a failed session in claude.ai/code, which shows the error. If it says that git couldn't authenticate, Noor checks the runner's git credentials.

On a runner started with `--use-anthropic-git-proxy`, she looks in the runner's log for `access denied by the git proxy`, or for a git error naming an `api.anthropic.com` address that contains `/git_proxy/`.